An events coordinator whose company is sponsoring Anthropic's conference receives a booth concept from an agency that relies on suggestive imagery to draw a crowd. She needs to know whether to approve it. The Code with Claude Code of Conduct rules it out. Sponsors are subject to the Code of Conduct, and they and their staff must not use sexualized images, activities or other material at any booth, session or event associated with the conference. Sponsor representatives are also expected to conduct themselves professionally at all times. The host is bound in a similar way: Anthropic's event organizers and staff will not use sexualized clothing, uniforms or costumes, or otherwise create a sexualized environment, and Anthropic staff are held to the same standard as all other conference participants.